A few minutes after her agent finishes replying, Noor, a DevOps engineer, changes its sandbox rules and asks the command to wait for confirmation. It times out, and her script treats the change as failed.

She is using the `openshell/` demo from anthropics/claude-quickstarts, where a session's NVIDIA OpenShell sandbox is stopped from about 60s after the agent's last turn. Against a stopped sandbox, `openshell policy update ... --wait` exits 124 after printing:

```
Timeout waiting for policy version N to load
```

The change is saved anyway, and it loads at the sandbox's next start, which in this demo comes with the session's next message. Noor has nothing to redo. The demo's runbook says to leave `--wait` off unless a worker, the `ant beta:worker run` process that serves the session inside the sandbox, is up.